To avoid launching the same machine twice, Ana named each Kubernetes Job after the Claude Code session it served. First requests work, but when a session needs a runner again, no new Job appears while the old one still exists.

Her script is the `spawn-runner` hook in Claude Code self-hosted environments (public beta on Team and Enterprise plans), and it uses the wrong key. Every re-request for a session carries the same `CLAUDE_RUNNER_SESSION_ID` with a new order ID.

The hook must be idempotent on `CLAUDE_RUNNER_ORDER_ID`, an opaque key that is unique per spawn request and safe for Kubernetes resource names. Redelivery of the same request must spawn at most one runner. She derives a deterministic name from the order ID and lets the platform reject duplicates:

```bash
name="runner-${CLAUDE_RUNNER_ORDER_ID}"
```

`CLAUDE_RUNNER_ACCOUNT_ID` is not a dedup key either.